**One set of cases for both fixing and scoring: a problem?**

*New to this. I have a batch of test inputs for my Claude app. My plan is to read the failures, patch the prompt until they pass, then quote the score from that same batch.*

That plan contains a key pitfall of eval hill-climbing, the practice of improving a Claude-powered app in rounds against a fixed eval. Tuning on the same cases you score on is a way to fool yourself. Gains on cases you read while iterating belong to the process and aren't the result. The `/claude-api hillclimb` workflow treats the test-set delta versus your starting point as the figure that counts, so the cases you tune on shouldn't be the ones that supply your final score.